"Anthropic apps - Claude Code and computer use" is a part of the Claude Academy course "Building with the Claude API" that shows two Anthropic tools in action. Claude Code accelerates development workflows and is deployed for automated development tasks. Computer Use automates UI (user interface) interactions. This part of the course also includes integration patterns for the Model Context Protocol (MCP).